A data engineer wants an AI agent to look through the company's warehouse and monitoring data without being able to change anything there. Boris Cherny of Anthropic raised this very point with Ramp during an Office Hours conversation. He asked whether Ramp's approach was essentially to go to BigQuery or Datadog, or a similar system, and give the agent a read-only service key. Ramp CTO Rahul Sengottuvelu answered, "That's right. Yeah, exactly."

Austin Ray, a Staff Software Engineer at Ramp, added that there are "good old fashioned hard controls on top of that." He named the principle of least privilege and described it as the basics of not even giving the agent the opportunity to do certain things. Following Ramp's pattern, the data engineer would issue a key that can only read, then add hard controls so that unwanted actions are unavailable to the agent.